JPMorganChase engineers were building their own agents as Claude spread across the firm, Anthropic reported on November 9, 2026. Anthropic named two kinds: pull request review agents and self-healing agents. The engineers were also sharing what works. In the same article, Anthropic said that teams at JPMorganChase were modernizing legacy systems.